**I'm parsing our Enterprise logs for role changes. How do I tell which mobile block was added to a custom role?**

Find the role event first, then read its action field. On Enterprise plans, a change to a role's Claude Mobile app restriction is recorded as `org_role_permission_added` or `org_role_permission_removed` in audit logs, and as `rbac_role_permission_added` or `rbac_role_permission_removed` in the Compliance API.

In both places the action field identifies the restriction. Block unmanaged apps shows up as `taint_public_mobile_apps_blocked`. Block all mobile apps shows up as that same value together with `taint_managed_mobile_apps_blocked`. The first value is common to both options, so check for the second one to distinguish them.